For a weekend hackathon, a student wants a web page where she speaks into her laptop and the words appear bit by bit. She is using Zoom AI Services Scribe, which has no documented real-time streaming API surface.

The `scribe` skill in the Zoom plugin for Claude describes pseudo-streaming, which imitates a stream through repeated short file uploads:

1. Capture microphone audio in short chunks.
2. Upload each chunk through the async fast-mode wrapper, a request/polling layer around Scribe's synchronous single-file call.
3. Poll for completion.
4. Append chunk transcripts in sequence.

The skill calls this a practical UI pattern for incremental transcript updates. It also says to treat it as "a fallback demo pattern, not the preferred production architecture," and not as a substitute for `rtms`, the plugin's skill for real-time live transcripts and media. A hackathon demo fits that description.